NumbersGame MCP, the Claude marketplace plugin for querying and updating QuickBooks Online and Xero, includes two tools for applying credits among those named in its listing: `apply_credit_memo` and `apply_vendor_credit`. A third listed tool, `convert_purchase_order_to_bill`, turns a purchase order into a bill. They match two write-back actions in the listing's description, applying credits and converting a purchase order.